**`tag_value_archived`**

`tag_value_archived` comes back with status `400` from the Claude Admin API's project tags endpoints (beta). The tag key involved takes any value, yet it keeps a list, and the value in your request is archived on that list. Use another value. The code appears in the `error.details.error_code` field of the error response.